Before starting Claude Code, a data engineer named Yuki exports `CLAUDE_CODE_ENABLE_TODO_TOOLS=1` in her shell so that work gets tracked as a written checklist. Her main session obliges, but a teammate running in a split pane adds no tasks.

A split-pane agent team teammate runs as a separate Claude Code process, and Claude Code doesn't pass it this variable from the shell. With no `--tools` list, no deny rule and the variable unset for the teammate, it has only the task-tracking tools (such as `TaskCreate` and `TaskList`) that its own model has by default. In a regular local session, those defaults cover Opus 4.7, Sonnet 4.6, Haiku 4.5 and earlier models.

To set the variable for the teammate too, Yuki passes it through `--settings` when she starts her session:

```bash
claude --settings '{"env":{"CLAUDE_CODE_ENABLE_TODO_TOOLS":"1"}}'
```